Removal is the only remedy for design system files whose contents are missing or that can't go in a design system artifact. Files with a name an artifact can't use get renamed. For the rest, removal is one of two choices: shrink files too large for an artifact, convert a kind an artifact can't hold, save again files that can't be opened, and fix files with characters that can't be read. These problems are reported by the "Check whether this design system can move to Claude" card in standalone Claude Design.